A caterer likes the idea of handing off her weekly client follow-ups, but she remembers the time a quote went to the wrong customer. She doubts she could trust any automation without watching it.

That memory is what the `build-agent` skill in Anthropic's Small Business plugin tells Claude to ask about. Its capture guide lists five useful questions for an owner describing the last time a task was done, and it says two of them matter most: "What went wrong the last time this went badly?" and "What would you never want this to do on its own?" The first reveals the failure mode and the second sets the hard limit. According to the guide, these two are what turn a fragile automation into one the owner will let run unattended. The guide's capture checklist has a field called Never for what the skill must not do on its own.